# How to prepare a deployment for Claude Opus 5.6

A Messages API application needs some platform and account work before its requests can move to Claude Opus 5.6. The first four steps below apply whichever model you are leaving. The last two depend on the starting model.

1. **Confirm availability.** Check that the platform you call Claude through offers Claude Opus 5.6.
2. **Change the model ID.** Set it to `claude-opus-5-6`. Then update every SDK, framework, or gateway in the request path that has to recognize the new ID.
3. **Do the setup for your cloud.** On Amazon Bedrock, check your endpoint and your regional prefix. On Microsoft Foundry, create a deployment hosted on Anthropic.
4. **Meet the data retention requirement.** Claude Opus 5.6 has one, and this step is yours if you have zero data retention (ZDR) or use a cloud platform.
5. **Check the Google Cloud endpoint.** If you start from Claude Opus 4.6, 4.5, or 4.1 and call the model through Claude Models on Google Cloud (Google managed), use a global or multi-region endpoint.
6. **Review account routing.** If you run several accounts, keep each conversation in the account where it started, or in a linked account. This step covers migrations from Claude Opus 5.5, 5, 4.8, 4.7, 4.6, 4.5, and 4.1, and from Claude Sonnet 5.

Changing only the model ID isn't a complete migration, because requests that work on your current model can return a 400 error on Claude Opus 5.6. Test in a development environment before you switch production traffic.